**A `trigger` of 90,000 compared with the default**

`trigger` is the token count at which threshold compaction takes effect, and its default is 150,000. Anthropic tested a value of 90,000 with Claude Haiku 5.5 on the Messages API, using turns of 10,000 tokens, and each request cost 70% less than under the default. The setting matters on this model because a prompt over 100,000 tokens makes every token in the request cost 5 times as much. The 70% figure is an internal, directional result and not a guarantee.